SEP-1034 is a Standards Track proposal for the Model Context Protocol (MCP), created on 2025-07-22 and now at Final status. It added an optional `default` value to every primitive type in elicitation schemas, the schemas that describe information a server asks a user for on demand. Previously only `BooleanSchema` had one, and the proposal extended it to `StringSchema`, `NumberSchema` and `EnumSchema`. Three other designs were considered and rejected: server-side templates, a new request type, and required defaults. The SEP is kept as a historical record, so the current MCP specification and its changelog are authoritative.